**Two places to install the commit-and-push reminder**

Devon supports forty repositories and wants Claude reminded to push its work in all of them, without opening forty pull requests. His sessions run in a Claude Code self-hosted environment (public beta, Team and Enterprise plans), where a runner process on his own host executes each session.

The runner-level install needs no repository changes. He saves the reference Stop hook script, which runs when Claude finishes responding, as `~/.claude/hooks/stop-hook-nudge.sh` on the runner host, makes it executable, and merges this block into `~/.claude/settings.json`. The runner seeds both into every session.

```json
{
  "hooks": {
    "Stop": [
      {
        "hooks": [
          {
            "type": "command",
            "timeout": 10,
            "command": "\"$CLAUDE_CONFIG_DIR/hooks/stop-hook-nudge.sh\""
          }
        ]
      }
    ]
  }
}
```

A team that prefers to keep the script with its code has a repo-level alternative: commit it to `<repo>/.claude/hooks/` and change the command path in settings.json to `$CLAUDE_PROJECT_DIR/.claude/hooks/`.